The `skills` field holds the skill references of a Claude Managed Agents agent. Its type is array, its maximum size is 500 references, and it is not required, since only `name` and `model` must be present on an agent object. Like the agent's other settings, `skills` is a top-level field of the persisted, versioned configuration served at `/v1/agents`.